# Onboarding memo: our memory layout for the travel planner agent

Welcome to the team. Our trip planner runs on Claude Managed Agents, where each session starts with a fresh context. Memory stores (beta) are how it keeps information between sessions, and these four points explain our setup.

**One agent configuration, many travelers.** We do not define an agent per customer. Every traveler gets a separate store, and the session we create for that person attaches it. The same pattern works per team or per project. Group trips get their own store too, because we archive it on the trip's schedule, independently of anyone's personal preferences.

**House rules live in a shared store.** Our itinerary conventions and destination knowledge sit in a single store attached read-only to all sessions. It stays apart from the read-write store that each session uses.

**Decide before the session starts.** Stores go in the `resources` array of the request that creates the session, and the ceiling is 8 per session. File resources are more flexible, but a running session cannot gain or lose a memory store. If a traveler's group-trip store was missing at creation, that session will never have it.

**Always state `access`.** An entry without it is attached `read_write`. Our agent reads traveler prompts, fetched web pages and third-party tool output, and all three are untrusted input. A successful prompt injection through any of them could write malicious text into a writable store, and later sessions would take that text as trusted memory. For that reason we reserve `read_write` for stores that the agent must change.